A developer building a sprint-planning agent on Claude Managed Agents wants it to use a task tracker's hosted MCP server, which exposes the tracker as agent tools. He is filling in the credential and stalls at the token fields, unsure where the first values come from.

How you obtain the initial OAuth access and refresh tokens depends on the MCP server, so the tracker's own documentation is the place to look. Hosted MCP servers typically require OAuth bearer tokens, and a service's native API key is typically no substitute.

Once he has both tokens, he stores them in a vault, Anthropic's credential store, as an `mcp_oauth` credential. The access token goes in `access_token`, and the refresh token goes in `refresh.refresh_token` alongside `client_id`, `token_endpoint` and `token_endpoint_auth`. From that point Anthropic auto-refreshes through `refresh.token_endpoint`, renewing the token before it expires.